At a staff meeting, an operations manager proposes dropping the review step for AI-drafted reports, arguing that today's systems are capable enough to go unchecked. Ingrid, who trains new analysts, wants a principled response.

She can draw on the AI Fluency framework from Claude Academy's AI Fluency Framework Foundations course. It holds that even the most advanced AI systems benefit from human judgment and oversight.

The framework also says what that oversight consists of. Product Discernment evaluates the quality of the outputs, Process Discernment assesses how the AI approached the task, and Performance Discernment evaluates how it behaved during the interaction. Together, these three skills help keep AI collaboration guided by thoughtful human judgment. Ingrid suggests keeping the review step and organizing it around those three checks.